Ring 5 of Anthropic's Claude API tutorial "Build a tool-using agent" rewrites the calendar agent with the SDK tool runner, called in Python as `client.beta.messages.tool_runner()` in the beta namespace. Its output is identical to that of Ring 3, which uses a hand-written loop. The program differs in three ways: it needs roughly half the lines, it contains no manual loop, and each tool's schema lives beside its implementation, because the `@beta_tool` decorator derives the schema from the function's signature.